A ski resort's lift-status service is written in Go. Whenever Claude answers a snow question badly, the developer tweaks the request settings, expecting the bad reply to vanish, yet it keeps showing up in the next request.

The service uses the tool runner, a beta SDK helper on Claude Platform that runs tools when Claude calls them and manages the conversation. The Go version behaves differently from the other SDKs on message history. It appends the assistant message and the tool results on every turn, with no condition attached. Editing the public `runner.Params` field changes the next request but leaves that append in place:

```go
// Applies to the next request; the last turn still gets appended.
runner.Params.MaxTokens = 2048
```

In C#, Java and PHP, calling a state setter inside the loop makes the runner skip its append. That discard-and-retry trick does not carry over to Go.